**Fable as the Claude Code advisor**

Fable can serve as the advisor in Claude Code, meaning the second model that Claude consults at key moments through the deprecated advisor tool. On some plans this has an extra condition: the user must consent to bill Fable usage to usage credits. If the `--advisor` launch flag requests Fable while the account still requires that consent, Claude Code exits with an error at launch, except for a background session, which starts without the advisor.